Managed Agents session output files, the files a session produces, can take a few seconds to be listed after the session goes idle. In the Anthropic Java SDK, the listing in question is `client.beta().files().list` with `scopeId` set to the session ID and the `managed-agents-2026-04-01` beta added. If that call runs right at the moment of idle, the outputs may not be in the result yet.